A board-game publisher separates its experiments from its live rules-answering product by using different workspaces. The developer made her federation rule in the experiments workspace and wants the new tunnel to end up there as well.

When the setup component for MCP tunnels on Claude Platform (research preview) is not told a workspace, it uses the organization's default. A federation rule scoped to any other workspace needs one more variable before provisioning with programmatic access:

```bash
export ANTHROPIC_WORKSPACE_ID=wrkspc_...
docker compose run --rm setup
```

The reference compose file already passes `ANTHROPIC_WORKSPACE_ID` to the `setup` service, next to the federation rule ID, organization ID and identity token. Because she leaves `TUNNEL_ID` unset, the setup component creates the tunnel, and it creates it in that workspace. A rule scoped to the default workspace needs no such variable.